Replaying a saved transcript once required cleanup before Claude would accept it: same-role messages in sequence triggered an error, and the opening input message had to come from `user`. On October 8, 2024, Anthropic dropped the opening-message requirement and began merging consecutive `user` or `assistant` messages into one message. Both changes were made to turn ordering in the Messages API, part of the Claude API.